Draup for Sales helps business-to-business sellers identify buyers at an account, which is a company they are researching. According to Draup's listing in the Claude marketplace, the plugin lists the account's key executives with their functions and their budget influence. It also reports recent executive arrivals and exits, so the seller sees who has lately joined the company and who has left.